The founder of a data-analysis notebook wants to stop asking customers for Claude API keys and have their accounts charged directly. Her product runs code for charts and hands long jobs to Claude Managed Agents, and she assumes every cost will still land on the customer.

Some costs won't. Linked billing, part of the Claude Platform OAuth beta, lets requests bill a customer's Claude organization, but three features can't bill a customer: Message Batches, Claude Managed Agents, and billable code execution. After a customer moves from their own API key to Linked billing, you pay for those.

A further restriction applies: an organization that Anthropic has limited to billing customers can't use these features at all. Before moving anyone, the founder should work out what her agent jobs and billable code execution would cost her, and whether her organization is limited in that way.